**Is there a REST call I should make from the browser to switch a listener off?**

The email-agent demo (anthropics/claude-agent-sdk-demos, TypeScript) specifies a WebSocket message for this. Listeners are the demo's event-driven scripts, and a client enables or disables one by sending the server a message shaped as `{ type: "listener_toggle", listenerId: string, enabled: boolean }`. The direction is client to server.

To turn off a listener whose config `id` is `boss_urgent`, with `ws` as the open WebSocket:

```typescript
ws.send(JSON.stringify({
  type: "listener_toggle",
  listenerId: "boss_urgent",
  enabled: false
}));
```

Send `enabled: true` to switch it on. Despite the name "toggle", the message states the desired value explicitly, so the client supplies the new state.